**Bundling an MCP connector with a skill**

A connector-and-skill bundle is the recommended shape of a Claude plugin for your own product. The MCP server gives Claude the product's tools, and the skill tells Claude when and how to use them. With a connector alone, Claude is left to work out your workflow from tool names. The skill is the place for the sequence of steps, the defaults, and a description of what good output looks like.